An agent that acts for a single person can use that person's sign-in, which fits the common assumption in authorization that a human stands behind each request. Agents serving whole teams and organizations do not fit it, and they often depend on a service account or a shared API key. Anthropic gave this account of the problem in its December 8, 2026 announcement of support for Workload Authorization Grant (WAG), an open standard that gives each agent its own credential.